Changes to code and to infrastructure that can be audited and reversed are what GitOps practices provide, according to Anthropic's Code Modernization Playbook. For a different need, keeping environments consistent all the way from development to production, the same Anthropic playbook points to Infrastructure as Code, abbreviated IaC.